**Q: So my full-page Zoom meeting finally loads in the browser, which took me a while! Now I'd like to find out who's attending and which user I am. Where do I get that?**

Make those calls in the `success` callback of `ZoomMtg.join()`. After a successful join in Client View, the full-page mode of the Zoom Meeting SDK for Web, the example in the Zoom plugin (from Anthropic's knowledge-work-plugins repository) calls `ZoomMtg.getAttendeeslist({})` and then `ZoomMtg.getCurrentUser({ success })`. Note the lowercase "l" in `getAttendeeslist`. The `getCurrentUser` callback exposes the current user at `res.result.currentUser`.

```javascript
success: (res) => {
  console.log('Joined meeting');
  ZoomMtg.getAttendeeslist({});
  ZoomMtg.getCurrentUser({
    success: (res) => console.log('Current user:', res.result.currentUser)
  });
},
```